**Does the Go tool runner validate tool input for me?**

My tool declares an input schema, so I dropped the checks in its handler, trusting the runner to reject bad input. I've now turned on `EagerInputStreaming`. Am I covered?

**Answer:** You are not, so put the checks back. The beta streaming tool runner in the Anthropic Go SDK, created with `client.Beta.Messages.NewToolRunnerStreaming`, builds each Claude message and runs its tool calls, but it does not validate the input against the tool's schema.

When you set `EagerInputStreaming` on a runner's tool (by also placing a `BetaToolParam` in `params.Tools` with that field plus the tool's `Name()`, `Description()` and `InputSchema()`), check the input in the handler, which is the function that runs for the tool call. For example, confirm that the fields your code depends on are present and usable before acting on them.